Getting a metrics question answered without leaving the conversation starts with choosing the right place: the Slack channel where the team discusses those metrics. A message posted there that mentions `@Claude` hands the question to Claude Tag. Depending on the request, the data comes from a query against a connected data warehouse or from reading the channel history. Both the progress updates and the finished result show up in the thread where the question was asked.